**Two destinations that no sandbox may reach, and the tests added on top**

The cluster's API Service and cloud metadata services must be unreachable from every self-hosted Claude Managed Agents sandbox on Kubernetes; a sandbox that connects to either won't start, however its egress is configured. Stricter configurations add tests. Internet addresses and node or cloud DNS addresses join the list under `closed` and `gateway`. The servers named in the pod's `/etc/resolv.conf`, which are cluster DNS, are tried on TCP port 53 under `closed` alone. `publicInternet` runs only the two universal tests. These three values belong to `egress.mode` in `cma-values.yaml`, and the tests are called startup checks.